`Large workflow` is a warning Claude Code displays for a dynamic workflow, a script that orchestrates many subagents. It appears on the run's progress line in the task panel below the input box once the workflow schedules more than 25 agents or its projected token total passes 1.5 million. The warning is advisory only and neither pauses nor limits the run; it directs you to `/workflows`, where you can stop it. A size guideline you choose yourself replaces the 25-agent threshold, and sessions with ultracode on don't see the warning.